`notifications/cancelled` is the message the MCP Inspector sends when you cancel an in-flight tool call on a legacy connection. Legacy here means the Model Context Protocol era before the 2026-07-28 revision, and it is the Inspector's default `protocolEra` setting for a server. The mechanism is different on a modern (2026-07-28) Streamable HTTP connection, where the Inspector does not send this notification and signals cancellation by closing the request's SSE response stream.